**Q: I assumed MCP picks a fresh pair of release managers for each release. Is that how it works? And what happens if one drops out halfway?**

The pair isn't replaced wholesale. Under SEP-3398, the Model Context Protocol (MCP) release cycle proposal accepted on 2026-10-14, the roles rotate: a manager spends one cycle as secondary and the next as primary. The Core Maintainers therefore choose an incoming secondary, and they do it before planning for the following release begins.

When a manager becomes unavailable, the Core Maintainers fill the gap with the usual procedure. A Maintainer self-nominates and needs affirmative votes from more than half of all eligible Core Maintainers. The revised assignments are then recorded.